# Code review: an `.mcp.json` change for Claude Code

A teammate proposes this Model Context Protocol (MCP) configuration for Claude Code, hoping to keep one server's tools visible and to run its prompts as commands:

```json
{
  "mcpServers": {
    "anthropic-skills": {
      "type": "http",
      "url": "https://mcp.example.com/mcp",
      "alwaysLoad": true
    }
  }
}
```

**Comment 1: rename the server (blocking).** Claude Code reserves `anthropic-skills` for skills synced from claude.ai. Under that name the server's tools would work, but its prompts would never appear as commands. A new name makes them show up.

**Comment 2: justify `"alwaysLoad": true`.** Claude Code normally defers MCP tools through tool search and discovers them on demand. This field exempts the server, so its tools load upfront. Every upfront tool occupies context that would otherwise serve the conversation, so please confirm that this server has a small number of tools that Claude needs on every turn.

**Suggested revision.** Assuming the tools meet that test, this entry exempts one HTTP server and leaves the other servers deferred:

```json
{
  "mcpServers": {
    "core-tools": {
      "type": "http",
      "url": "https://mcp.example.com/mcp",
      "alwaysLoad": true
    }
  }
}
```

**Comment 3: scope.** The pull request description also mentions controlling which servers the whole organization can use. Claude Code handles that through managed MCP configuration. An organization can deploy a fixed set of servers with `managed-mcp.json`, provide servers to every user with `managedMcpServers`, and restrict servers with `allowedMcpServers` and `deniedMcpServers`. That work belongs in a separate change.